**The exit line of a chess-club pairing script**

A chess club's Python script has Claude draft tournament pairings, and its Messages API loop ends on this test:

```python
if response.stop_reason == "end_turn":
    break
```

The volunteer maintaining it is moving to hosted sessions and needs a new way to tell that the pairings are done.

With Claude Managed Agents (beta, header `managed-agents-2026-04-01`), the session announces the end itself. It emits `session.status_idle` once the agent has nothing more to do. The client opens the session's event stream, sends the task, iterates over the events, and breaks on that type:

```python
with client.beta.sessions.events.stream(session.id) as stream:
    client.beta.sessions.events.send(
        session.id,
        events=[{"type": "user.message", "content": [{"type": "text", "text": task}]}],
    )
    for event in stream:
        if event.type == "session.status_idle":
            break
```

The comparison is now on `event.type` rather than on a response's `stop_reason`.